**Not missing a Safety Case with EFS on Amazon Bedrock**

Catching every Safety Case is the responsibility of the party that holds an end customer's S3 bucket and KMS key under Enterprise Frontier Safeguards (EFS), since that party does the reviewing. It may be the platform offering Claude through Amazon Bedrock or the end customer. The mechanism is S3 event notifications, set up when the bucket is created. They should cover two prefixes, not just one: `review-cases/` and `review-notices/`.